`"claude-sonnet-5-6"` and `"claude-haiku-5-5"` are the current-generation model ids for a cheaper tier than Claude Opus 5.6 on the Claude API. In the Anthropic Go SDK, either one replaces the default `"claude-opus-5-6"` as a plain string in the `Model` field of `anthropic.MessageNewParams`. The version numbers differ: the Sonnet id ends in `5-6`, the Haiku id in `5-5`.

```go
Model: "claude-sonnet-5-6",
```